Allowing a hostname such as `myapp.test` is not enough in Claude Code when that name points back to your own machine. With Bash sandboxing on, the sandbox network proxy turns the request away. Listing the IP address and port next to the name in `sandbox.network.allowedDomains` solves it, for example `127.0.0.1:3000` alongside `myapp.test:3000`. You can recognize this case by the message `resolved to a loopback address`.